**Q: I know the Claude API's headers and limits pretty well from last time. Fine to work from memory while tuning latency?**

Fetch the current documentation page first. Availability, parameters, headers, limits and prices can all change, so for latency work they should come from a page fetched in the current session. Memory and static guides aren't reliable for them.

The claude-api skill's `/claude-api latency-optimize` workflow applies this rule to itself. Each lever (a type of change that may cut the wait) points to a live page to fetch, and if that page disagrees with the latency optimization guide, the fetched page wins. A price or limit you remember should be handled the same way and checked against the fresh page before you rely on it.